**Q: For cheap, high-volume classification I've always sent `thinking: {"type": "disabled"}`. Now it returns a 400. What's the least thinking I can get?**

You've reached a Claude model with thinking always on if the 400 `invalid_request_error` reads:

```text
"thinking.type.disabled" is not supported for this model. Use "thinking.type.adaptive" and to minimize thinking, set "output_config.effort" to "low".
```

These models reject `disabled`. Remove the `thinking` field (`Thinking` in the C# and Go SDKs), and the request uses adaptive thinking. Your control is now the effort level, set in `output_config.effort`. Lowering it reduces cost or latency, and `low` is the value that the error message recommends for minimizing thinking.